**Can Anthropic give me a second issuer URL so the MCP vendor can tell my two accounts apart?**

All `wag` (workload authorization grant) credentials of an organization share one issuer in Claude Managed Agents (beta), so the issuer can't distinguish accounts. The `aud_tenant` field does that job. Its name means "audience tenant": the audience is the authorization server receiving the grant, and the tenant is your account there. Set it in the credential's `auth` object:

```json
{
  "type": "wag",
  "mcp_server_url": "https://mcp.example.com/mcp",
  "aud_tenant": "acme-sandbox"
}
```

The server can then issue the token for the correct account. The value allows up to 256 printable ASCII characters and no spaces. Java and PHP call the field `audTenant`; C# and Go call it `AudTenant`.